**Timeline: selected Insights articles on claude.com, July to December 2026**

Readers looking for research, trends, and analysis on how AI is changing the way organizations work, plan, and build can find it in Insights, the resource section that claude.com keeps at claude.com/resources/insights. Five of its 2026 articles show the range of subjects.

**Jul 7, 2026.** "How people are using Claude Cowork" reported on a sample of Claude Cowork sessions. Roughly half of all usage in that sample comprised "the work around the work," meaning tasks that are part of a broad swath of jobs but are rarely a person's core responsibility.

**Sep 24, 2026.** An article titled "Coding sessions are longer and use more context. Claude Opus 5.5 is built with that in mind." described Claude Opus 5.5, Anthropic's latest Opus model at the time, as priced and trained to optimize costs for how developers code now.

**Oct 22, 2026.** "LLMs are making formal software verification feasible at a much larger scale" argued that ways are needed to prove that code is free of bugs, and that formal software verification could provide this guarantee.

**Nov 13, 2026.** "Building strong safety evaluations" offered recommendations for designing, running, and reporting safety evaluations, based on Anthropic's own experiences.

**Dec 9, 2026.** "The political economy of multi-agent governance" took up the problem that groups of AI agents can fail together even when each one acts sensibly. It looked at five classic failures of collective action, four of them observed in Anthropic's own systems, and tested potential mitigations drawn from the history of "multi-human systems."